A film festival's programmer reviews the scheduling agent's held actions in one sitting, then presses Save. The developer is defining the payload for that button and would like to avoid one network request per decision.

Claude Managed Agents (beta) takes each decision as a `user.tool_confirmation` event, and a single `events` request can carry several. The fields are `type`, `tool_use_id` (the ID of the tool-use event), `result` (`"allow"` or `"deny"`, named `Result` in C# and Go), and `deny_message`, which explains a denial. In Python:

```python
client.beta.sessions.events.send(
    "sesn_011CZkZAtmR3yMPDzynEDxu7",
    events=[
        {
            "type": "user.tool_confirmation",
            "tool_use_id": "sevt_011CZkZbMpR8aS3Wtv5Yq2Ln",
            "result": "allow",
        },
        {
            "type": "user.tool_confirmation",
            "tool_use_id": "sevt_011CZkZcNqT9bT4Xuw6Zr3Mo",
            "result": "deny",
            "deny_message": "Screen 2 is closed on Sunday. Use Screen 4.",
        },
    ],
)
```

Include only calls whose `evaluated_permission` is `"ask"`, since the API rejects a confirmation for any other event with a 400 error.